An engineering manager at a software company wants AI helpers that pick up assignments next to human staff inside shared projects. His team is small, and he is looking for a company that built something similar on an existing agent platform.

Asana did. It built AI Teammates, agents that work alongside people in Asana projects, take on tasks and draft deliverables. According to Anthropic's September 28, 2026 post, the Asana team used Claude Managed Agents and added advanced features faster than it could have otherwise.

Managed Agents is Anthropic's suite of composable APIs for building and deploying production-grade agents at scale. It handles secure sandboxing, authentication and tool execution for the customer, and it includes long-running sessions and multi-agent orchestration. When the manager shares the example, the claim about speed should be attributed to Anthropic's post.